`mcp__plugin_my-plugin_database-tools__*` is the Claude Code permission rule that matches every tool of the `database-tools` MCP server when that server comes from a plugin named `my-plugin`. For servers that a plugin provides, the `<server>` slot in `mcp__<server>__*` takes the plugin-scoped form of the name, here `plugin_my-plugin_database-tools`, rather than the server name by itself.

```json
{
  "permissions": {
    "allow": ["mcp__plugin_my-plugin_database-tools__*"]
  }
}
```